"The Founder's Playbook: Building an AI-Native Startup" is a guide published on claude.com. Its starting premise is that AI is reshaping how startups are built, and it remaps the startup journey according to that change. The guide organizes the journey into four core stages: Idea, MVP (minimum viable product), Launch, and Scale. It is listed as an 85-minute read.